To inspect one agent among the many in a Claude Code dynamic workflow (a background script that runs subagents in phases), move to its phase with `↑` or `↓` and press `Enter` or `→`. Pressing `f` there narrows the agent list by status, and each further press cycles the filter. Another `Enter` or `→` on an agent opens its detail, which scrolls with `j` and `k` when it overflows. `Esc` or `←` backs out a single level. All of this happens in the progress view opened by `/workflows`, which starts from the phases and their agent counts.